**Q: How much work stalls when a scripted call is waiting on me? I'm estimating throughput for a Claude Managed Agents pipeline with slow reviewers.**

Little has to stall. In a session with async tools (beta), where the agent calls tools from scripts, a confirmation holds a single call. That call doesn't start until you allow it, and the only code forced to wait is code that needs its result. Everything else can continue: the agent itself, its other scripts, and the other calls in the same script.

Two caveats belong in your estimate. The server can delay a call, so "can continue" is no promise of an immediate start. And for a custom tool, the hold is your job: your client keeps the call waiting until you allow it.